On a language-exchange app, new profile bios wait in a queue until staff approve them the next morning. The developer sends every bio to the Claude API as its own request, and the bill keeps climbing as signups grow. Nobody needs an instant verdict on any of them.

Batch content moderation with Claude fits this case. Instead of one bio per request, the developer includes several bios in the context of a single prompt and asks Claude to assess which of them should be moderated. The technique is meant to reduce costs, and it applies where real-time moderation isn't necessary, as with this overnight queue. In Anthropic's Python example, one API call to `claude-haiku-4-5-20251001` handles the entire group and asks for a JSON object listing the messages that contain violations.